The **Encryption keys** section of the Claude Console belongs to customer-managed encryption keys (CMEK), and it is reached through the Data retention page. A dropdown menu sits at the top of that page. Select **Organization** from the menu to see the section. That selection is the first thing to check whenever the section seems to be absent.